**Q: I'm nervous about asking Claude to clean up after a binder-gauntlet cluster run. Won't it wipe the work volume along with everything else?**

Not according to Anthropic's Binder Gauntlet guide. On Route B, which runs the GPU steps as batch jobs on your cluster, clean-up starts when you ask Claude to remove what it created for the run. The guide says Claude removes only objects that carry that run's labels, and removes them by name. It keeps the work volume until you tell it otherwise. Your results are also not held only on the volume: the guide says that during a Route B run, Claude copies the tables and selected models back from the work volume to your working folder as the run progresses.